The issuer's discovery document for agent tokens on a self-hosted Claude Managed Agents server states where the key set is served. That location is `<issuer>/.well-known/jwks.json` unless you change it. Whatever URLs serve your keys, all of them need the updated key set after each key change. Changing the stated location is appropriate only when the key set is hosted outside the issuer URL. In that case, give the URL to `export-issuer` and also set it on the server in `agent_identity.jwks_uri` (`CMA_AGENT_IDENTITY__JWKS_URI`).